`meeting.participant_joined` and `meeting.participant_left` maintain the participants list in the meeting dashboard example of the Zoom plugin for Claude (`anthropics/knowledge-work-plugins`). A join event appends the fields of `payload.object.participant` with the status `'in_meeting'`. A leave event searches the list by `user_id` and, if it finds a match, changes the status to `'left'` and records `leave_time`.

```javascript
case 'meeting.participant_joined':
  meeting.participants.push({
    ...payload.object.participant,
    status: 'in_meeting'
  });
  break;
  
case 'meeting.participant_left':
  const p = meeting.participants.find(
    p => p.user_id === payload.object.participant.user_id
  );
  if (p) {
    p.status = 'left';
    p.leave_time = payload.object.participant.leave_time;
  }
  break;
```